**Keeping shell variables out of stdio MCP servers**

Stdio MCP servers spawned by Claude Code ordinarily inherit the environment of your shell. You can narrow that to two ingredients: a safe baseline, and whatever the server's own configured `env` lists. Setting `CLAUDE_CODE_MCP_ALLOWLIST_ENV` to `1` selects this narrower behavior. A server that relies on a shell variable outside the baseline then needs that variable in its configured `env`.

```json
{
  "env": {
    "CLAUDE_CODE_MCP_ALLOWLIST_ENV": "1"
  }
}
```